Rafael is a contractor who wrote a tool for granting or refusing employees' asks for more Claude spending. It works for one client and fails with 400 errors for two others. The tool calls the approve and deny endpoints for spend limit increase requests in the Claude Enterprise Admin API, which is in public beta and has two organization-level conditions. The error message shows which one is unmet.

The message "this endpoint is not supported for this organization type" means that the organization is not on an Enterprise plan. The message "overage billing is not enabled for this organization" means that usage credits are not enabled. Both endpoints return these as 400 responses. For the second case, Rafael asks the client's Primary Owner, who can enable usage credits under Billing settings in Claude.